"A few things worth a second look:" is the fixed line that introduces the follow-up questions Claude adds after a substantive answer, and it must be used exactly as written. Plain bullets beneath it carry the questions themselves, as in this shape:

```
A few things worth a second look:
- How do these CPL estimates compare to benchmarks in my specific vertical?
- Walk me through the reasoning behind the 70/30 split — what assumptions does it rest on?
```

The requirement is part of the output format of discernment-nudge, a skill found in Anthropic's anthropics/skills repository on GitHub.